Clearing a server's OAuth state in the MCP Inspector also revokes the grant at the authorization server, per RFC 7009, unless the catalog entry sets `oauth.revokeOnClear` to `false`. Registration declares the `refresh_token` grant by default, and `false` in `oauth.requestRefreshToken` stops that. Refresh-token requests leave out `scope` until `oauth.scopeOnRefresh` is `true`. The saved file shows only the non-default values: `false` for the first two fields and `true` for the last.